**How to resolve a brand name in the S&P Global funding-digest skill**

The sector seed reference (`sector-seeds.md`) of the funding-digest skill, part of the partner-built S&P Global plugin in anthropics/financial-services, lists seed companies that act as starting points for a sector. It states that all of them were validated against S&P Global's identifier system. Claude is still told to validate seeds with `get_info_from_identifiers` and to expand them with `get_competitors_from_identifiers`, and a brand name can come back empty because it differs from S&P Global's legal entity name.

1. Look up the brand name with `get_info_from_identifiers`.
2. If the results are empty, keep the seed for now and retry with its alias, the S&P Global legal name.
3. If the legal name also fails, the company may not be indexed yet.
4. As a last resort, use the `company_id` directly as the identifier.

The alias table covers five brands:

| Brand name | S&P Global legal name | company_id |
|---|---|---|
| Together AI | Together Computer, Inc. | C_1860042219 |
| Character.ai | Character Technologies, Inc. | C_1829047235 |
| Runway ML | Runway AI, Inc. | C_633706980 |
| Adept AI | Adept AI Labs Inc. | C_1780739313 |
| xAI | X.AI LLC | C_1863863313 |

A name can also resolve to the wrong company. The reference warns that "Lemon8" matches Lemon8 B.V., a small Dutch company, and not the ByteDance social media app. ByteDance's apps are subsidiaries with no independent funding rounds, so Lemon8 must not be used as a seed.